**Telling Claude where an ID comes from**

Lucía has written two Python functions for a conference venue's MCP (Model Context Protocol) server. One returns an ID for a new event, and the other needs that ID. She wonders where to explain the connection so that Claude can see it.

The place is each tool's description. In a function marked `@mcp.tool()`, the text in triple quotes is the description. For an ID that links tool calls, which MCP calls a handle, the descriptions tell Claude which tool returns it and which tool takes it as an input:

```python
@mcp.tool()
def create_event(name: str) -> dict:
    """Start planning an event. Returns an event_id."""
    ...

@mcp.tool()
def add_room(event_id: str, room_id: int) -> str:
    """Book a room for an event. Needs the event_id from create_event."""
    ...
```

The first description names `event_id` as the result, and the second names both the input and the tool that produces it.